**Q: I'm an estimator. When Claude for Manufacturing drafts a quote or supplier package for me, where do my internal notes and costing go if they can't be in the sendable part?**

They sit outside the sendable block, the delimited text that goes to the customer or supplier. That covers internal notes, assumptions about pricing policy, candidate supplier lists, what the plant pays today and the figures block. The internal cost sheet is marked off with delimiters of its own:

```
=== INTERNAL COST SHEET — NOT FOR CUSTOMER ===
…
=== END ===
```

With both documents labeled explicitly, a reader never has to guess which one is the internal sheet and which one can be sent.